# How to move Python code across the 0.1.0 rename of the Claude Agent SDK

Version 0.1.0 of Anthropic's Python SDK changed the product's name from Claude Code SDK to Claude Agent SDK, because the library is meant for building AI agents in any domain and not only for coding. The same release contained breaking changes, which the steps below work through in order.

**1. Rename the options type.** `ClaudeCodeOptions` became `ClaudeAgentOptions`. Every import and every type reference needs the new name.

```python
# Before
from claude_agent_sdk import query, ClaudeCodeOptions
options = ClaudeCodeOptions(...)

# After
from claude_agent_sdk import query, ClaudeAgentOptions
options = ClaudeAgentOptions(...)
```

**2. Collapse the two prompt fields.** Release 0.1.0 merged `custom_system_prompt` and `append_system_prompt` into one field, `system_prompt`. Search for both old names and configure the prompt through the new field.

**3. Request the Claude Code prompt if the agent relied on it.** As of 0.1.0, the Claude Code system prompt was no longer included by default, which left the developer in full control of agent behavior. To use it, set the preset explicitly:

```python
options = ClaudeAgentOptions(
    system_prompt={"type": "preset", "preset": "claude_code"}
)
```

**4. Check which version you are landing on.** Release 0.1.0 also stopped automatically loading filesystem settings, meaning `settings.json`, `CLAUDE.md`, slash commands and subagents. That default held only until 0.1.53. Since 0.1.53 the settings load unless you opt out, and on 0.1.60 or later the opt-out is `setting_sources=[]`.